**`capabilities.code_execution` in the Claude Models API**

`capabilities.code_execution` says whether code that a model runs in the code execution tool can call the request's other tools. Programmatic tool calling works this way, and so does dynamic filtering for web search and web fetch. Despite its name, this entry in the Claude Models API does not report support for the code execution tool itself. That is reported separately, in `capabilities.server_tools.code_execution`.

```json
"code_execution": {
  "supported": true
}
```